**The goal of text chunking**

Text chunking, the division of documents into pieces for a RAG (Retrieval Augmented Generation) pipeline, aims to produce chunks with two properties. Each chunk should maintain semantic coherence, so that its content holds together in meaning. Each chunk should also provide meaningful context at the moment it is retrieved and placed into a prompt, for instance a prompt sent to Claude on Google Cloud's Vertex AI.